Losing a data retention exemption, or other access Anthropic previously granted, is a possible result of one setup step for Claude Platform user profiles on cloud platforms. The step is also one that the platform can't reverse by itself. For both reasons, a conversation with the Anthropic account team comes first whenever an AWS account or Google Cloud project holds access of its own and the platform plans to link it.